After a reorganization, a company might want the Google Cloud project where it calls Claude to sit under a different Anthropic organization. Neither organization's admins can make that change, because only Anthropic can move the project or remove its link. Attaching it to both isn't possible either, since the limit is one organization at a time. These rules hold for every linked cloud account, whether it's an AWS account, a Google Cloud project, or an Azure subscription, so decide which organization should hold it before you link.